**`session.status_idle` and `session.status_terminated` as loop exits**

A loop that follows dynamic workflow runs in Claude Managed Agents (beta) stops on `session.status_terminated`, or on `session.status_idle` with `end_turn` when no run is open. It keeps waiting at every other idle, so your own code must handle `budget_reached` and `retries_exhausted`. In this Python excerpt, `stream` is the session's event stream and `open_runs` is the set of runs created but not ended, maintained by branches not shown:

```python
for event in stream:
    match event.type:
        case "session.status_idle":
            if not open_runs and event.stop_reason.type == "end_turn":
                break
            # Handle budget_reached and retries_exhausted here.
        case "session.status_terminated":
            break
```